**Glossary: terms in the AI-native founder's toolkit**

The entries below follow the usage in Anthropic's "The founder's playbook: Building an AI-native startup," which describes startups in 2026.

**Agents.** These are specialized AI assistants. The playbook lists four things they can do: read files, run commands, execute code and even browse the web.

**Agentic coding.** This term covers tools that let an aspiring founder state in plain language what they want to build and then direct AI through generating, testing, debugging and refactoring the code. The playbook says the result is a production-grade codebase, produced at the speed and scale of a full engineering team, and sums up the idea as "the engineer who's always available, never blocked." The earlier routes to software were a technical co-founder, a contract dev shop or enough runway to hire an engineering team.

**Claude Cowork.** The playbook brings up this product in its discussion of workflow automation, the practice of configuring recurring operational tasks to happen automatically. It says Claude Cowork integrates with a startup's interconnected systems, giving the project management tool, the communication stack and data sources as examples, and that nobody has to build and maintain those integrations. For the companies the playbook calls Day Zero startups, that builder and maintainer is almost always the founder.

**Conversational intelligence and research.** Under this heading the playbook casts AI as an "on-call expert for every domain." It applies to things a founder needs to know in the first year and almost certainly doesn't know going in, such as what makes a product roadmap defensible. The former answer was to find someone who knows, at a possible cost to a bootstrapped or pre-seed founder in building time or in early capital paid to a consultant.